An operations engineer named Kwame notices that his MCP server for video transcoding jobs is getting busier, yet no more videos are being processed. One client asks about the same job again and again, and another keeps asking about jobs that do not exist.

Both symptoms are named in SEP-1686 (Tasks), the Model Context Protocol proposal created 2025-10-20. A task there is a request whose status and result can be queried later by task ID. The proposal says receivers, the parties running tasks, SHOULD monitor for suspicious patterns, and gives many failed task lookups and excessive polling as examples. Kwame adds monitoring that counts failed lookups and tracks how often status is polled.

The proposal documents the experimental tasks feature of the `2025-11-25` specification as accepted; the draft specification moves tasks into the `io.modelcontextprotocol/tasks` extension (SEP-2663).